**Q: Our network team wants to know what outbound traffic to permit before we pilot Claude Desktop with a third-party inference provider. Do I have to put that list together myself?**

You don't. Claude Desktop's in-app configuration window computes the network egress allowlist (the outbound destinations to allow) for your settings, and its **Export** menu includes a **Firewall allowlist (`.txt`)** option made for your firewall or network team.

Open the window with **Help → Troubleshooting → Enable Developer Mode**, then **Developer → Configure Third-Party Inference…**. Fill in **Connection** first, complete the other sections your deployment needs, and export the `.txt` file. The allowlist is computed from your settings, so enter them before you export it.